**Four mistaken assumptions about mounted files in Claude Managed Agents**

Claude Managed Agents (beta, header `managed-agents-2026-04-01`) gives an agent files by mounting them in the session's sandbox. A developer uploads a file through the Files API and then lists it in the session's `resources` array. On Amazon Bedrock, sessions get files without the Files API. Developers new to the feature can carry over expectations that do not hold.

*"A leading slash means the root of the sandbox."* The `mount_path` field should indeed be absolute, starting with `/`, but the platform roots it under the session's uploads directory. This Python resource entry lands at `/mnt/session/uploads/notes.md`, and not at `/notes.md`:

```python
{"type": "file", "file_id": file.id, "mount_path": "/notes.md"}
```

*"Nested paths need their folders made first."* No setup step is required. Give a file the `mount_path` `/reports/q3/summary.txt`, and the `reports` and `q3` directories are created automatically, so the file appears at `/mnt/session/uploads/reports/q3/summary.txt`.

*"An agent could overwrite my upload."* It cannot. The sandbox holds a read-only copy, which the agent is able to read, and the original uploaded file stays out of its reach for modification.

*"Only certain extensions are accepted."* The agent can work with any file type. Source code, data files, documents, archives and binary files are the commonly named categories, but they illustrate the range and do not form an allowlist. A file whose extension appears in none of those categories is still something the agent can work with.